**How to Build a Basic Eval Pipeline for Claude in Python**

These steps follow the Claude Academy course "Building with the Claude API". They assume a `dataset.json` file of test cases, each with a `task` field, plus the course's helper functions `add_user_message` and `chat`.

**Step 1. Run one prompt.** Write a function that inserts the task into the prompt template, builds a message list, and returns what Claude says.

```python
def run_prompt(test_case):
    prompt = f"""
Please solve the following task:

{test_case["task"]}
"""
    messages = []
    add_user_message(messages, prompt)
    output = chat(messages)
    return output
```

**Step 2. Run and grade one test case.** Call `run_prompt`, assign a score, and return a dictionary. The score of 10 is a placeholder that real grading logic has to replace later.

```python
def run_test_case(test_case):
    output = run_prompt(test_case)

    # TODO - Grading
    score = 10

    return {
        "output": output,
        "test_case": test_case,
        "score": score
    }
```

**Step 3. Cover the whole dataset.** Loop over the test cases, call `run_test_case` on each, and append every result to one list.

```python
def run_eval(dataset):
    results = []
    for test_case in dataset:
        result = run_test_case(test_case)
        results.append(result)
    return results
```

**Step 4. Load the data and start the run.** Read the JSON file and hand the parsed dataset to `run_eval`.

```python
import json

with open("dataset.json", "r") as f:
    dataset = json.load(f)

results = run_eval(dataset)
```

After the call returns, `results` holds one dictionary for every test case in the file. The calls nest in a fixed order: `run_eval` calls `run_test_case`, which calls `run_prompt`, which sends the prompt to Claude through `chat`.